**Q: I think the Postgres session store in the Claude Agent SDK is corrupting my transcripts. The JSON I read back has its keys in a different order than what was written, and my string comparison fails.**

Nothing is corrupted. The reference Postgres `SessionStore` adapter for the TypeScript SDK stores entries as `jsonb`, and `jsonb` reorders object keys. An entry can therefore come back with the same content in a different key order.

The reordering is safe under the `SessionStore` contract, because the SDK never byte-compares entries. Your check is the part to fix: don't compare stored entries byte for byte in your own code or tests. Compare the parsed values in a way that ignores key order.